**TODO(workshop-3): the filing analyst in the research-desk workshop**

TODO(workshop-3) is a stub in `src/lib/provision.ts`, filled in during Act 2 ("Staff the desk") of the research-desk workshop in Anthropic's cwc-workshops GitHub repository. It defines the filing analyst agent. The participant gives the analyst a multiagent coordinator roster, made up of the two specialist agents plus a self entry, and attaches the edgartools skill. The self entry is written like this:

```ts
{ type: "self" }
```

The workshop uses the stub to show that a "sub-agent" in Claude Managed Agents is only another agent, listed on its coordinator.